Success hides something useful during Google Cloud setup of customer-owned storage for Enterprise Frontier Safeguards (beta). When the bucket passes **Test setup** or gets activated by the Admin API, the Claude Console no longer displays the command that was filled in with your own values. Two things are therefore yours to retain: the whole folder containing `customer-bucket-setup-gcs.tf`, and a saved copy of the `terraform apply` command.